`client.messages.stream()` is the streaming helper of the Anthropic TypeScript SDK. It provides event handlers and accumulation, meaning that it builds up the final message from the streamed events. A handler attached with `.on("text", ...)` receives text as it arrives, and `await stream.finalMessage()` returns the complete message.

```typescript
const anthropic = new Anthropic();

const stream = anthropic.messages
  .stream({
    model: "claude-opus-5-6",
    max_tokens: 1024,
    messages: [{ role: "user", content: "Say hello there!" }]
  })
  .on("text", (text) => {
    console.log(text);
  });

const message = await stream.finalMessage();
console.log(message);
```